**Our team keeps most things in multi-region buckets on Google Cloud. Can I point Anthropic's External Storage at one of those through Terraform, or does location matter?**

Location matters, and a multi-region bucket won't work. In the Anthropic Terraform provider's `anthropic_beta_external_storage` resource, `provider_config.gcp.region` holds the bucket's Google Cloud region, for example `us-east5`. The value must be one of the single regions that the setup guide lists. Dual-regions aren't supported, and neither are multi-regions.

```terraform
gcp = {
  region = "us-east5"
}
```

Being a single region is therefore only part of the condition, since the region also has to appear in the setup guide's list. Check that list before creating the bucket that Anthropic will write inference data to.